**Where the ID for resume and fork comes from**

Resuming a Claude Agent SDK session adds to a specific earlier conversation, and forking starts a new session from a copy of its history. Neither works without the ID of the session in question. A run hands over that ID in its result message, even if the run ended in an error. In TypeScript the message is an `SDKResultMessage`, in Python a `ResultMessage`, and in both languages the value sits in `session_id`.

```typescript
if (message.type === "result") {
  sessionId = message.session_id;
}
```